**Diagnosing a failed sign-in on a self-hosted Claude Managed Agents server**

Sign-in with an identity provider token can fail in two ways on a self-hosted Claude Managed Agents server. If the caller's groups map to nothing in the issuer entry's `roles` list, the server logs `token holds no role` and responds with `403`. If the token itself doesn't pass one of the server's checks, search the log for `oidc token` to find out why; the caller in that case receives `401`.